**Where do I find the commands in Claude Code? People keep mentioning things like compact and init and I have no idea where they live.**

Type **`/`** and Claude Code opens the command menu. A command is any input that starts with a slash, such as `/init`, which generates a starter `CLAUDE.md` project memory file, or `/compact`, which summarizes the conversation to free up context. On an empty prompt, `/` shows every command available in your setup, including custom, plugin and MCP-provided ones (MCP, the Model Context Protocol, connects external systems to Claude as tools). A few commands vary by platform and plan. For keyboard shortcuts, which vary slightly by terminal and IDE, press `?`.